# Deciding Whether Claude Duet Fits

Claude Duet is Anthropic's proactive agent, powered by Opus 5.5 and offered as a research preview. Four questions help settle whether it suits a given person.

**1. Is the plan eligible?** Claude Duet is on a waitlist, and that waitlist is for Claude Pro and Max subscribers in the US. Someone on a Team or Enterprise plan is not covered yet.

**2. Is there a suitable device?** Phone users get a standalone app on iOS and Android. Anyone at a computer can open Claude Duet on the web at claude.ai.

**3. Is the work the kind that can be handed off?** Claude Duet receives work through messages. It takes tasks large and small, carries on while the user is away, and holds for the user's ok when it matters. For a person running a business, it can take on part of the load:

- It finds unpaid invoices and drafts the reminders.
- It prepares payroll for the user to review.
- It gets contracts ready to send.

**4. Are the preview's limits acceptable?** Anthropic gives three warnings about Claude Duet as a research preview. It may misread a thread. It may miscalibrate what is urgent. It can also miss something that arrives between its check-ins with the user. A person who is considering Claude Duet for time-sensitive matters should weigh those three possibilities before relying on it.